The lifecycle record of Claude Haiku 4.5 consists of three entries. Its release date was October 15, 2025. Its status reads Active (legacy), and the model is still available even though a newer Haiku model, Claude Haiku 5.5, is current. Its retirement entry reads "not sooner than October 15, 2026", which gives a lower bound and does not name the day on which the model will actually be retired.